Two buttons are planned for a crossword-construction platform: one lets individual puzzle authors sign in with Claude, and the other lets a publisher take over the bill for its Claude usage. The developer asks whether these produce the same kind of record.

Both produce a connection, which in Claude Platform OAuth (beta) is the record of a link to your app, with an ID that starts with `ocon_`. What gets linked differs:

- A customer's connection ties the publisher's Claude organization to one of your user profiles, the records in your own organization that stand for customers.
- A sign-in connection ties an author's Claude account to your app.

The platform should store each ID with its kind, since a sign-in connection's access token can't bill anyone. A stored ID can also be sent as `connection_id` to `https://auth.claude.com/v1/oauth/revoke` to end that link.